**`GetMessage` in the Zoom plugin's Windows message loop guide**

`GetMessage` is a blocking call for reading Windows messages, the messages through which the Zoom Windows SDK dispatches its callbacks. According to the Windows message loop guide in the Zoom plugin (anthropics/knowledge-work-plugins), it waits when no messages are available instead of returning. The guide lists its CPU usage as efficient and its flexibility as low.

```cpp
MSG msg;
while (GetMessage(&msg, nullptr, 0, 0)) {
    if (msg.message == WM_QUIT) {
        break;
    }
    TranslateMessage(&msg);
    DispatchMessage(&msg);
}
```